**501 from Claude Platform OAuth, no error string in the body. It's a 5xx, so back off and retry?**

Don't retry this one. A `501` without a string `error` means Anthropic has turned the endpoint off. That reading applies at the pushed authorization request (PAR) endpoint, the token endpoint, and the revocation endpoint, so test for `501` before your general `5xx` retry branch. When it comes from the revocation endpoint, contact Anthropic support or your account team.

Refresh requests (`grant_type` set to `refresh_token`) are the exception. A refresh response that has no string `error` follows the separate refresh-failure procedure whatever its status, `501` included. Claude Platform OAuth is a Beta Service, so its endpoints, parameters, and behavior can change.